A craft brewery's health check reports that the inventory helper is configured for the production channel, yet Claude in Slack behaves as if it isn't there. The check only tests whether the helper's ID comes back from the API.

That test is too weak. Get Bundle Plugins, in the beta Claude Tag API for Claude Enterprise organizations, returns everything a Bundle (the configuration attached to Slack channels or workspaces) holds, in one unpaginated response. It says nothing about whether a plugin loads. A plugin stays listed after it stops loading because it was deleted, withheld by content scanning, or hidden along with its marketplace.

The response can also contain plugins hidden from members after they were added, plus entries stored through claude.ai that aren't plugin IDs. An update can carry any of these entries back unchanged, so a sync tool doesn't need to filter them out.